A cost spreadsheet that multiplies every Claude model's base input price by 10% to estimate cached input overstates the cost for eight models. It doubles the true figure for Claude Sonnet 5.6, Sonnet 5.5, Opus 5.6, and Opus 5.5, where the rate is 5%. It quadruples the figure for Claude Mythos 5.2, Mythos 5.1, Fable 5.2, and Fable 5.1, where the rate is 2.5%. The 10% rate for prompt cache reads holds only for the remaining models.